Claude Managed Agents is what Anthropic's own sales team used to rebuild its inbound process. Carl Johnson, a sales development leader at Anthropic, reports that a Claude-powered buying agent now answers most inbound customers. He also shares how that changed the way the sales team works.